`/desktop` and `claude --desktop` became available on Linux desktops in Claude Code 2.1.335, released December 3, 2026. The first is a slash command typed inside a Claude Code session, and the second is a flag given to the `claude` command in a shell.

```
/desktop
```

```
claude --desktop
```